# Code Review: A `web_fetch` Override for a Documentation Agent

A teammate submitted this override for the built-in `web_fetch` tool. It belongs in the `configs` array of the `agent_toolset_20260401` entry sent to the Claude API's Create Agent endpoint (`POST /v1/agents`, Managed Agents beta, `anthropic-beta: managed-agents-2026-04-01`). The agent should read only the company's documentation site.

```json
{
  "name": "web_fetch",
  "allowed_domains": ["https://docs.example.com/guides"],
  "blocked_domains": [],
  "max_content_tokens": 8000
}
```

**Comment 1: the domain entry is a URL.** Entries must be plain hostnames with no scheme, port or path, so this should be `docs.example.com`. A URL may be fetched when its host is a listed domain or a subdomain of one.

**Comment 2: both lists are present.** `allowed_domains` limits fetching to the listed hosts, `blocked_domains` forbids the listed hosts and their subdomains, and the two cannot be combined. The requirement here is an allowlist, so keep `allowed_domains`.

**Comment 3: an empty list is rejected.** `blocked_domains: []` would fail even by itself. Leave the field out when there is nothing to list. The upper bound for either list is 64 entries.

**Comment 4: the token cap has an exception.** `max_content_tokens` (an int32 or null) sets the maximum tokens of fetched text content included in context per call. Binary content such as PDFs is outside the cap, so the value 8000 does not limit a PDF fetched from the documentation site.

Revised version:

```json
{
  "name": "web_fetch",
  "allowed_domains": ["docs.example.com"],
  "max_content_tokens": 8000
}
```